**My Claude demo compiled until I added a tiny `struct` near the top. Why did that break it?**

Position is the problem. In a C# program made of top-level statements, every statement has to come before any type declaration. A `record`, `class` or `struct` placed above something like `var client = new AnthropicClient()` triggers error CS8803 (top-level statements must precede type declarations). Move the type below the final statement, to the end of the file:

```csharp
using System;
using Anthropic;
using Anthropic.Models.Messages;

var client = new AnthropicClient();
var question = new Question("What is a monad?");

var message = await client.Messages.Create(new MessageCreateParams
{
    Model = "claude-opus-5-6",
    MaxTokens = 1024,
    Messages = [ new UserMessageParam { Content = question.Text } ],
});

Console.WriteLine(message);

record Question(string Text);
```

The Anthropic SDK calls stay as they were, and only the declaration moves.